Kenji hesitates before writing his retry logic. After a refusal he wants a second model to continue the half-finished answer, but that model rejects requests ending in a partial `assistant` message with a 400 error, so he assumes he must discard the partial text.

Ending `messages` with an `assistant` turn for the model to continue is called prefill, and some models don't support it. The beta Claude Messages API makes an exception for retries that redeem a `fallback_credit_token`, the code returned in a refusal's `stop_details`. When the retry uses the appended-assistant form, meaning the same request body plus one `assistant` message with the partial output, on a model that otherwise disallows assistant-turn prefill, the token also authorizes that one prefill.

The authorization covers only that single prefill. The form is unavailable for requests with `output_format` set or forced `tool_choice`.